Memory store support in Claude Managed Agents spans four platforms, each in beta. Memory stores let an agent carry information across sessions.

- Claude API: header `agent-memory-2026-07-22`.
- Amazon Bedrock: header `managed-agents-2026-04-01`, with access through memory tools the service runs.
- Claude Platform on AWS: header `agent-memory-2026-07-22`; sessions on self-hosted environments can't attach stores.
- Claude Models on Google Cloud (Anthropic managed): header `agent-memory-2026-07-22`; stores aren't supported for sessions on self-hosted environments.